To have presentations and documents follow company standards without restating those standards in every request, a user can store the color palette, typography rules and layout specifications in a folder that Claude loads when the task is relevant. Anthropic states that Claude then applies them on its own while creating the presentation or document. This is the brand guidelines Skill, the worked example of a Skill in Anthropic's March 5, 2026 article "Skills explained."